Large uploads over slow connections need room in both size and time on their way to a self-hosted Claude Managed Agents server. If an operator's proxy caps bodies below 500 MB, or ends requests before 50 minutes, it falls short of what the Files API (in preview on self-hosted servers) calls for. The limits to raise are the ones that apply to `POST /v1/files`, the request that clients send to upload a file.